**Is there a Claude Platform feature for reaching MCP servers that aren't on the public internet, and can I just switch it on today?**

The feature is MCP tunnels, and you can't simply switch it on: on Claude Platform it is in research preview, and you have to request access at https://claude.com/form/mcp-tunnels before trying it. A tunnel carries MCP requests from Anthropic to MCP servers in your private network. Your side opens the connection those requests ride on, by running a connector called cloudflared that dials outward, so no inbound port is needed. If your organization works in Claude Enterprise, look at MCP tunnels in Claude Enterprise, which are documented separately from the Claude Platform ones.